**Q: My chat UI should show Claude's text as it arrives. I call Google's managed Claude over plain HTTP, at a URL ending in `:rawPredict`. Do I stay on that URL?**

No, streaming has its own URL ending. Claude Models on Google Cloud (Google managed) receives requests at an Agent Platform endpoint URL, and the suffix depends on the kind of request:

| Request | URL ends in |
| :-- | :-- |
| Non-streaming | `:rawPredict` |
| Streaming | `:streamRawPredict` |

For your chat UI, send the request to the URL ending in `:streamRawPredict`, and keep `:rawPredict` for any calls that don't stream. The other rules for hand-written requests to this offering still apply: the URL names the model, so `model` stays out of the body, and `anthropic_version` goes in the body and not in a header.